Picking a font-family or an easing curve means selecting from a set, so a design playground (an interactive HTML explorer with a live preview) offers a dropdown for it. Turning a border or a hover effect on or off calls for a toggle, while sizes, spacing and radius are set with a slider, such as one running border-radius across 0–24px. These pairings are set out in the design-playground template of the Playground plugin's playground skill, found in anthropics/claude-plugins-official.